A developer building a recipe-suggestion app in Python has been testing with a key copied from the AWS Console. She now wants a token that expires, and she expects to hunt for a special client option that accepts it.

No separate option exists. On Claude Platform on AWS, a short-term API key (a time-limited token generated from AWS credentials) goes to the SDK the same way as a key generated in the AWS Console, through `api_key`:

```python
from token_generator_for_aws_external_anthropic import TokenGenerator
from anthropic import AnthropicAWS

token = TokenGenerator(region="us-west-2").get_token()

client = AnthropicAWS(api_key=token, aws_region="us-west-2")
```

`TokenGenerator` comes from AWS's Python token-generator library and reads AWS credentials through the standard provider chain. `AnthropicAWS` is the beta Python client for the platform, and it sends the value in an `Authorization: Bearer` header. In her deployment, the process holding AWS credentials can call `get_token()` and hand the result to the process that builds the client.